**A conversation about a contract-review tool on Claude Opus 5.6**

"Reviewers say findings are missing since we moved from Claude Opus 5.5," the newer developer said. "Is that the model?"

"It can be," her colleague answered. "Claude Opus 5.6 writes more concisely, and in rare cases that's too terse for detailed work like legal review. This system prompt text addresses it."

```text
Do not set yourself a word, page or item target. Keep each point tight, but never shorten the work by leaving points out: the reader uses it as the full record and will not re-read the sources, so anything omitted is lost to them. Keep any summary short and let the body run as long as the material needs.
```

"So it just asks for more words?"

"No. Each point stays tight and the summary stays short. What it removes is a self-chosen length target and the dropping of points, because the reader relies on the output as the whole record and won't return to the sources."

"Then I'll add it to all our products."

"Only where detail is lacking. In Anthropic's testing legal work became more complete, but legal and research responses ran 25–35 percent longer and cost 15–25 percent more."

She scrolled further. "Long reviews also use compaction, the Claude API beta that summarizes the conversation. We request it on demand with `maxTokens` at 4,096 in the Java SDK."

"That's a different kind of summary, and there the model runs long. Anthropic found its compaction summaries longer than those from Claude Opus 5.5, and at 4,096 a long conversation often got none. Use 16,000 or more. PHP spells the field the same way, C# and Go use `MaxTokens`, and the API name is `max_tokens`."

"On every request?"

"For on-demand compaction, on the request asking for the summary. And write a branch for when no summary comes back."